**One file, one command**

Samuel, a research assistant, wrote a helper that pulls text out of web pages. He hands it around with a separate list of libraries and a note saying "install these first", and he does not want an agent to juggle those extra steps.

When an Agent Skill needs reusable logic like this, it should bundle a self-contained script in its `scripts/` directory. Self-contained means that the script declares its own dependencies inline. The agent then runs it with a single command, with no separate manifest file and no install step.

Several languages support this. Python uses PEP 723 inline metadata, Deno uses `npm:` and `jsr:` import specifiers, and Bun takes versions in the import path. The matching run commands are:

```bash
uv run scripts/extract.py
deno run scripts/extract.ts
bun run scripts/extract.ts
```